**Q: I'm new to multi-thread sessions. My client only listens to the main thread's stream. If a subagent needs my input on a tool call, will I see it there, and will I see the result too?**

You will see the call, but the result can be elsewhere. In a Claude Managed Agents session with async tools and more than one thread (beta, header `managed-agents-2026-04-01`), a subagent's call that waits on you reaches the primary thread's stream immediately, so a client on that stream learns about it right away.

A result that the server writes for that call appears on the subagent's stream. To follow such a call from request to server-written result, read the subagent's stream as well as the primary one.